**One parser for reading and writing project tags**

Code that handles the response from reading a claude.ai project's tags can also handle the response from setting them, since the two have the same form in the beta Admin API for Claude Enterprise. A write reports the project's complete set of tags afterward. If a project had `cost_code` and `team` and `team` was just removed, the answer shows what is left. The object's type is `project_tags`.

```json
{
  "type": "project_tags",
  "claude_project_id": "claude_proj_01KGp4eZNug9ri4kE35RSppq",
  "tags": {
    "cost_code": "CC-4410"
  }
}
```